**Q: How does Blast Radius know which migrations are pending? I'm curious whether anything from my project runs before I've said yes.**

Some of your project's code does load before you answer. Blast Radius is a Claude Code mod that holds risky shell commands, migrations among them, and shows what they would change. To list pending migrations it runs the migration tool's own status command, for example:

```bash
python3 manage.py showmigrations
```

That status command loads your project's code before you choose Proceed or Cancel, so pressing Cancel refuses the migration but comes after the code has been loaded. If the status command fails, the pane says it couldn't list the migrations.